`client.beta.sessions.create` starts a Claude Managed Agents session in the Ruby SDK's beta namespace. It needs an agent that already exists, referenced below by a typed hash holding the agent's ID and version. The call also passes an environment ID, an `async_tools` setting and a title. The `id` of the returned object identifies the session.

```ruby
session = client.beta.sessions.create(
  agent: {type: "agent", id: agent.id, version: agent.version},
  environment_id: environment.id,
  async_tools: {type: "enabled"},
  title: "Quickstart session"
)
puts "Session ID: #{session.id}"
```